# Google-Managed Data Controls in the Claude API

A user profile in the Claude API carries encryption key and storage bucket settings for Claude on Google Cloud's Agent Platform. These settings live in an object called `BetaGoogleManagedDataControls`. Every user profile has one. You can read it and update it, but you cannot create it or delete it, so all configuration work consists of editing an object that already exists.

The beta endpoint for edits is Update Google-Managed Data Controls:

```
POST /v1/user_profiles/{user_profile_id}/providers/google/data_controls
```

The path parameter `user_profile_id` is the profile's ID, which has the form `uprof_...`. A call can switch a control on or off, or change the key or bucket assigned to a region.

Two controls can appear in the request body. `cmek` is the customer-managed encryption key control, and `storage` is the customer-owned storage control. A request sends one of them or both. Updates are partial: any control or region that the request doesn't mention keeps its current setting.

Keys and buckets are assigned region by region, and the region of a request is determined by the Google endpoint that receives it:

| Region code | Google endpoints it covers |
|---|---|
| `us` | The US multi-region endpoint, and the regional endpoint of every location whose name starts with `us-` |
| `eu` | The EU multi-region endpoint, and the regional endpoint of every location whose name starts with `europe-` |
| `sg` | The `asia-southeast1` regional endpoint |
| `global` | The global endpoint, wherever Google serves the request |

These four codes are not a closed set, because Anthropic may add regions.